An annual report in PDF form and the same report as a text page are limited differently by the Claude API's web fetch tool. The text page gets shortened once it passes the token cap in `max_content_tokens`. The PDF is binary, so that cap doesn't cover it. If adding the PDF would exceed the page or size limits for PDFs in a request, the fetch fails, and the `web_fetch_tool_result` is an error with the code `content_too_large`.